A consulting firm has two arrangements with Anthropic: a Business Associate Agreement (BAA) and Legacy Zero Data Retention (ZDR). A developer building an internal slide-drafting tool on Claude Platform on AWS is enrolling in a safeguards beta and reaches a prompt about health data. The slide tool handles none, so confirming looks harmless.

For a company with both a BAA and Legacy ZDR, confirming is the wrong move. Such a company uses Enterprise Frontier Safeguards (EFS) in a new organization. It should not confirm that its current organization is free of protected health information (PHI), whether in the Verification Portal or through its Anthropic account team.

The confirmation applies to the organization, and the resulting record rules out HIPAA readiness for it. The developer leaves the prompt unconfirmed and pursues EFS in a new organization instead.